After each run of its seating-chart agent, a conference-planning app should show organizers which files belong to that run. The TypeScript developer assumes the Anthropic SDK will handle the opt-in as it does for his other agent calls.

The run is a session in Claude Managed Agents, a beta product, and the right call is `client.beta.files.list` with `scope_id` set to `session.id`. Filtering by `scope_id` requires the beta header `managed-agents-2026-04-01`. The SDK adds that header on namespaces such as `client.beta.sessions`, but `client.beta.files` does not add it, so he passes it himself through `betas`:

```typescript
const files = await client.beta.files.list({
  scope_id: session.id,
  betas: ["managed-agents-2026-04-01"],
});
```

This is an exception to the general rule. The Files API is out of beta, and its other requests need no beta header.